# Code review: registering a customer's S3 bucket with the Python SDK

A developer on Claude Platform submitted this Python call to register an Amazon S3 bucket held by their customer, Example Co, for Enterprise Frontier Safeguards (EFS):

```python
storage = client.beta.organization.external_storage.create(
    display_name="Example Co retention",
    provider_config={
        "type": "aws",
        "account_id": "444455556666",
        "bucket_name": "exampleco-claude-retention",
        "region": "us-east-1",
    },
)
```

**Blocking: no user profile.** The call omits `user_profile_id`. A customer's bucket has to be tied to the customer's user profile when it is connected, and there is no way to attach the profile later. Left out, data from other customers can land in Example Co's bucket. The corrected version:

```python
client = anthropic.Anthropic()

storage = client.beta.organization.external_storage.create(
    display_name="Example Co retention",
    user_profile_id="uprof_011CZkZCu8hGbp5mYRQgUmz9",
    provider_config={
        "type": "aws",
        "account_id": "444455556666",
        "bucket_name": "exampleco-claude-retention",
        "region": "us-east-1",
    },
)

print(f"id: {storage.id}")
print(f"status: {storage.status.type}")
```

The returned object carries the registration's ID in `storage.id` and its status in `storage.status.type`.

**Blocking: wrong credential.** The pull request runs this script with the credential the team uses for customer onboarding calls. That is not the one to use here. These are the same Admin API calls as for customer-owned storage, and they take the credential described for authenticating those S3 storage requests.

**Question for the author.** Are `account_id`, `bucket_name` and `region` the values Example Co sent? The AWS account ID, the new bucket name and its region all come from the customer.

**Follow-up.** This call registers the bucket but does not create it. Someone still has to fetch the setup file and its commands from the Claude Console and give them to Example Co to run.